**Since message threads store my conversation on the server, I can drop my local history and just hold the resumption token, right?**

That's risky. When you combine a Claude API message thread with the Resumable Messages beta (header `resumption-2026-10-08`), the thread stores the complete blocks and you keep the token. However, the thread's server storage expires long before the token does. Keep your own copy of the conversation and of the complete blocks too.

Two more cases need handling. A response on a thread might not get a token at all. And if a turn ends without any complete block and you don't resume it, leave its `assistant` message, with empty `content`, in your copy of the conversation instead of removing it.